**Memory path collisions on macOS hosts in Claude Managed Agents**

Two memory paths such as `Notes.md` and `notes.md` differ only in case, and they collide on a macOS volume left at its case-insensitive default. This affects self-hosted environments in Claude Managed Agents (beta, Claude API), where the worker you run downloads memory stores onto your own filesystem. To keep such paths distinct, follow Anthropic's recommendation and run the worker on a case-sensitive filesystem.